**Q: My reading is that in the Zoom Video SDK for Linux the same call covers both creating a session and joining one. Have I got that right?**

Yes. The Zoom plugin's video-sdk skill, in Anthropic's knowledge-work-plugins repository, lists `joinSession()` as the method to join or create a session. You call it on the `IZoomVideoSDK` object, the SDK's root singleton, after `initialize()`. It takes a `ZoomVideoSDKSessionContext` carrying three values in the skill's example: `sessionName`, `userName` and a JWT `token`. The return value is an `IZoomVideoSDKSession*`, the object that exposes session details and users.

```cpp
ZoomVideoSDKSessionContext ctx;
ctx.sessionName = "my-session";
ctx.userName = "Bot";
ctx.token = "jwt-token";

IZoomVideoSDKSession* session = video_sdk_obj->joinSession(ctx);
```